# Worked example: alert triage with an API-triggered Claude Code scheduled task

**Situation.** A monitoring tool raises an alert whenever an error threshold is crossed. The on-call engineer currently starts every investigation from a blank terminal. The team wants a first pass done automatically by a Claude Code cloud scheduled task, a saved prompt with repositories and connectors that runs in the cloud. The feature is in research preview, so its API surface may change.

**Step 1: confirm the fit.** Scheduled tasks are meant for unattended, repeatable work that has a clear outcome. Triage qualifies, because each alert calls for the same investigation and ends in a proposed fix.

**Step 2: choose among the three trigger types.** A Schedule trigger runs hourly, nightly, weekly, or once at a set future time, but alerts follow no timetable. A GitHub trigger reacts to repository events like pull requests or releases, and an alert is neither. An API trigger fires on demand when something sends an HTTP POST with a bearer token to the task's own endpoint, which matches this case.

**Step 3: skip the schedule.** Despite the feature's name, a schedule is optional. With an API trigger alone, the task runs when its endpoint is called.

**Step 4: pass the alert and refer to it.** The monitoring tool calls the endpoint and sends the alert body as `text`. The task's prompt tells Claude to investigate the alert in that fire payload, meaning the data sent with the triggering call:

```
Investigate the alert in the fire payload. Pull the stack trace,
correlate it with recent commits in this repository, and open a
draft pull request with a proposed fix and a link back to the alert.
```

**Result.** On-call opens a draft pull request that already links to the alert and reviews the proposed fix.